A utility company's developer found a gap in a table of past Claude events. His loader wrote its bookmark as soon as each response arrived, then crashed before inserting the rows, so the next run started beyond them.

A backfill of the Compliance API Activity Feed, which pages toward older activities, saves in the opposite order. It starts from the stored cursor, or omits `after_id` to start from the beginning. It then pages with `after_id=<last_id>` until `has_more` is `false`, and persists the final `last_id` only after every page it covers has been stored.

```text
cursor = stored_cursor
loop:
  if cursor is not null:
    page = GET /v1/compliance/activities?after_id={cursor}&limit=100
  else:
    page = GET /v1/compliance/activities?limit=100
  store(page.data)
  if page.last_id is not null:
    cursor = page.last_id
  if not page.has_more: break
persist(cursor)
```

After a crash, this loop begins again from the last persisted cursor.